**Q: When Warp's code review agent was producing bad comments, I assume they solved it by rewriting the prompt and fixing up AGENTS.md. Right?**

A: No, those were stopgaps. Warp's engineers had complained that the company's internal code review agent made unhelpful comments and produced low-quality output. It was a case of a wider problem: a first-pass prompt that gets 80% of a task correct can still be noisy and annoying for the user. The team first rewrote the prompt by hand based on the code review failures it observed, which made the output more usable but didn't scale. Improving context files like AGENTS.md also helped, yet it was far from a complete fix. Warp's eventual solution, described in Anthropic's August 26, 2026 article, was a self-improvement loop built on Agent Skills.